Not every provider that serves Claude supports server-side refusal fallbacks. In that case the retry can move into the Anthropic PHP SDK, which repeats refused `->beta->messages` calls on a fallback model such as Claude Opus 4.8, spelled with whatever model ID that provider uses. This excludes `MantleClient` and `Foundry\Client`, whose retries the developer codes. For other clients the setup is a `middleware` entry in the client's `requestOptions` holding a `RefusalFallbackMiddleware`, paired with a `BetaFallbackState` for each conversation.

```php
use Anthropic\Lib\Middleware\RefusalFallbackMiddleware;

// Use the provider's model ID here
$middleware = new RefusalFallbackMiddleware([['model' => 'claude-opus-4-8']]);
// Give the client requestOptions: ['middleware' => [$middleware]]
```